An operations engineer at a publishing house, Hannah, has two tickets open. A colleague asked Zoom to erase data and now wants that withdrawn. Someone else asked for an export and wants to see which files it produced.

In the Zoom Accounts API, both jobs use the same path with a different HTTP method. The Zoom plugin for Claude, in Anthropic's `knowledge-work-plugins` repository, lists them in its Accounts reference under the Data Requests tag:

```
DELETE https://api.zoom.us/v2/data_requests/requests/{requestId}
GET    https://api.zoom.us/v2/data_requests/requests/{requestId}
```

`DELETE` cancels a data deletion request; its operation ID is `CancelDataRequest`. `GET` lists the downloadable files for an export data request; its operation ID is `GetDownloadableFilesforDataRequest`. Hannah fills `{requestId}` with the deletion request for the first ticket and with the export request for the second, then confirms each operation's scopes on the Zoom API Hub.